**`index.query` with a Voyage embedding**

`index.query` is the Pinecone method that searches the index in the Claude Cookbook's Python recipe "Retrieval-augmented generation using Pinecone" (February 18, 2024). The recipe gives it three arguments. `vector` receives the `.embeddings` attribute of the result that Voyage AI's `vo.embed` returned for the question. `top_k=5` asks for five matches, and `include_metadata=True` is also set. The response is stored in `results`.

```python
question_embed = vo.embed([USER_QUESTION], model="voyage-2", input_type="query")
results = index.query(vector=question_embed.embeddings, top_k=5, include_metadata=True)
```